`/v1/messages` with `effort` is the applicable endpoint for the data handling status of Claude's effort parameter, the control that sets how many tokens a response uses. Its status for zero data retention is eligible, with a qualification: restrictions apply to Covered Models. Its status for HIPAA is also eligible. On this Messages API endpoint, the level is set in `output_config.effort`.